A platform engineer runs Claude Code sessions on her company's own machines. She wants their outbound traffic to leave through one point that she operates, so that each machine doesn't need its own route to package hosts, internal services and Anthropic.

The Claude Code self-hosted Agent Proxy does this. She installs it on a Linux VM of its own, or in a Kubernetes pod, and then points her self-hosted runners, the machines that run the sessions, at its address. From then on, sessions reach the hosts they are allowed to call through the proxy, and the proxy also carries the runners' calls to the Anthropic API. The Agent Proxy is in public beta and has limits, which she should check before she begins the setup.